# Lint rules for attachment entries in eval results

A reviewer can apply these rules to any runner that writes the claude-api skill's eval format and is read in the skill's full viewer.

**Rule 1: an entry says what the file is and where it lives.** Each attachment is an object holding a `kind` and a `ref`, and it may add an `alt` description. The `ref` is measured from the flow root, `.claude/hillclimb/<flow>/`. This input entry passes, and the viewer shows it above the first user turn:

```json
{"kind":"pdf","ref":"baseline/inputs/case_3.pdf","alt":"source doc"}
```

**Rule 2: the `kind` matches the file, because it selects the renderer.** An `html` entry loads in a scrollable, sandboxed iframe. A `pdf` entry uses the viewer native to the browser. Entries of kind `image` or `svg` appear inline, while `json` and `text` are set inside a `<pre>`. All of them can be collapsed with a Hide/Show toggle.

**Rule 3: an output appears once.** The rule is called "one slot per artifact". Flag any runner that attaches a generated page and additionally saves a screenshot of it as a separate file.

**Rule 4: a fenced block is not the record of an artifact.** The viewer automatically adds a "> Render" toggle to fenced `html`, `svg` and `json` blocks found in an assistant turn's `content`. On a turn that already carries attachments, however, that toggle is switched off, which makes `Turn.attachments` the single source. A turn that attaches an HTML page and leaves its companion SVG only as a fenced block therefore gives the reviewer no way to render the SVG inline; the SVG needs its own attachment.